**Code review question: a colleague totals our Claude Files API storage by iterating `client.files.list()` with no `.data`. Bug or fine?**

It's correct, and adding `.data` would introduce the bug. The Anthropic Python SDK paginates automatically when you iterate the list result itself, fetching across all pages, so this loop visits every file:

```python
for f in client.files.list():
    print(f"{f.id}: {f.filename} ({f.size_bytes} bytes)")
```

The `.data` attribute holds the first page and nothing more. A storage total built from it would leave out every file beyond that page. Reach for `.data` only when the first page really is all you want. For a sum of `size_bytes` to compare against the 1 TB per organization limit, direct iteration is the right form.